A `tool_result` block answers a `tool_use` block in the Claude Messages API, matched by ID, and stands alone in its user message. Text placed right after it sets a pattern of user text following every tool result, which Claude follows by ending its turn with an empty response. The correct pair of messages in Python:

```python
{
    "role": "assistant",
    "content": [
        {
            "type": "tool_use",
            "id": "toolu_123",
            "name": "calculator",
            "input": {"operation": "add", "a": 1234, "b": 5678},
        }
    ],
},
{
    "role": "user",
    "content": [
        {"type": "tool_result", "tool_use_id": "toolu_123", "content": "6912"}
    ],
},
```